An internal corporate development team weighing an acquisition needs to see how a target's business lines up with its own. To map those overlaps and complements, the S&P Global plugin in anthropics/financial-services uses S&P Capital IQ's Business Relationships data. The result is Strategic Fit Analysis, which the plugin's `corp-dev.md` reference treats as the signature of the Corporate Development tear sheet. The instruction attached to it reads "do not skip or compress it," because the analysis is a mandatory part of the document.